**`notifications/subscriptions/acknowledged`**

`notifications/subscriptions/acknowledged` is the notification that a Model Context Protocol (MCP) server sends first to confirm a `subscriptions/listen` subscription, per SEP-2575 (Final, created 2025-06-18). Its `notifications` param includes only types the server supports and agreed to honor, so unsupported ones are omitted. The current specification is authoritative over this preserved SEP. In TypeScript:

```ts
export interface SubscriptionsAcknowledgedNotification extends Notification {
  method: "notifications/subscriptions/acknowledged";
  params: {
    notifications: {
      toolsListChanged?: boolean;
      promptsListChanged?: boolean;
      resourcesListChanged?: boolean;
      resourceSubscriptions?: string[];
    };
  };
}
```